**Q: Every quote our Claude insurance chatbot produced in testing had the right figures, though it sometimes skipped quoting when a customer clearly wanted one. Do we pass?**

Not yet. The metric that applies is content generation effectiveness, and correct figures cover only part of it. It measures whether Claude determines correctly when to generate informational content, and also how relevant that content is. In a car insurance chatbot, that means checking how well Claude identifies the moment to generate a quote as well as how accurate the quote turns out. A missed quote counts against the timing side. The target is 100 percent accuracy, set that high because this information is vital to a successful customer interaction.